**Q: We're a software business, so I'm curious: did any software company see quick gains from Assembled Assist, and how far did it plan to take automation?**

One did, according to Anthropic's case study of Assembled, which identifies it only as "a leading consumer software company." In its first two weeks of using Assembled Assist, the AI agent and copilot built on Claude, the company saw material improvement in both average handle time per case and CSAT (customer satisfaction score). The case study gives no figures for those two gains. At the time, the company planned to automate at least 25% of all support tickets as part of a company-wide growth push, so that number was a goal and not a reported result.